`inference.model_fallback` (`CMA_INFERENCE__MODEL_FALLBACK`) controls whether a self-hosted Claude Managed Agents server asks for server-side fallback on its model calls. It defaults to `true` and applies only to the `anthropic` provider. While it is on, calls carry a `fallbacks` field and this beta header:

```
anthropic-beta: server-side-fallback-2026-07-01
```

A proxy named in `ANTHROPIC_BASE_URL` might reject the field or the header. If the proxy answers with a `400` or a `422`, the server repeats the call without them.